**The five connection states of an MCP server in the Python Agent SDK**

`"connected"`, `"failed"`, `"needs-auth"`, `"pending"` and `"disabled"` are the states that the Python Agent SDK can report for an MCP server. One of these strings appears under `status` for every server that `get_mcp_status()` lists, and a `name` always accompanies it. Both keys can be indexed directly because they are the required fields of `McpServerStatus`.

```python
# response is the result of ClaudeSDKClient.get_mcp_status()
needs_auth = [
    s["name"] for s in response["mcpServers"] if s["status"] == "needs-auth"
]
```